Before a regional bookstore chain's social team adds anything new, Tomasz, who looks after their software, wants to know what it does behind the scenes. The team has asked for the Social Posts Skills - Automations.app plugin from the Claude marketplace, and his question is simple: does it come with its own means of connecting out or reporting usage?

The listing answers in one line: "Instruction-only; no built-in network client or telemetry." In other words, by the listing's account, the plugin's 15 Agent Skills consist of instructions for working on organic social posts. It ships no component of its own for making network requests, and no telemetry, which is the automatic collection of usage data. Tomasz can note this in his review as the listing's own claim about the plugin.